A voice-ordering system for a pizza chain turns reasoning off for simple orders and gives it a fixed token allowance for complicated ones. After the model name is changed to Claude Fable 5.2, every request on both paths comes back as a 400 error. The two paths send these settings:

```text
thinking: {type: "disabled"}
thinking: {type: "enabled", budget_tokens: N}
```

Claude Fable 5.2 and Claude Mythos 5.2 reject both. The first tries to disable thinking, and the second is manual extended thinking. These models use adaptive thinking, in which the model itself determines when to think and how much. It is always on, just as it is on Claude Fable 5.1.

The developer deletes both settings from the Messages API requests. To influence how deeply Claude Fable 5.2 thinks about an order, he uses the effort parameter instead.